`managed-agents-2026-04-01` names the beta header behind GitHub access in Claude Managed Agents, the feature that mounts repositories in a session sandbox and connects agents to the GitHub MCP server. The feature has beta status on each platform that offers it: the Claude API, Claude Platform on AWS, and Claude Models on Google Cloud (Anthropic managed).